**Managing Claude Console admins through an API**

A team that wants to handle the admins of its Claude Console organization through API calls has had a way to do so since January 7, 2027. Coverage reaches most organizations, though not all of them. The Claude Platform interface that provides this admin management is the Admin API.